# Questions and Answers: Safeguards and Oversight in Claude Code 2.1.332

**Why did `/permissions` reject my rule?**
Since Claude Code 2.1.332, the command refuses a rule that would be skipped at the next start and shows why. Typing `rm -rf` without a tool name is one such rule.

**My session started in auto mode. What caused that?**
The release changed terminal and VS Code sessions that were moved to Sonnet 5 or 5.5 on Bedrock Mantle, Agent Platform and Foundry. They start in auto mode when no mode is set. To prevent it, set `disableAutoMode` to `"disable"`.

**Why is computer use refusing actions on my Mac?**
On macOS it was updated to newer safety rules, under which some actions are refused and typing can be slower. The release also let the Screen Recording permission prompt restart Claude Code and resume the chat, and it reduced the context that computer use takes until Claude uses it.

**What became more careful in Code Mode?**
With 2.1.332, Claude in Code Mode confirms before it discards worktree changes and reads artifact files before it publishes them. It updates an existing artifact instead of making a second. A resumed session tells Claude up front that earlier script variables are gone. Tool search shows long MCP tool descriptions in full where they fit, as a cut description could lead to wrong calls.

**Can messages that Claude sends be logged?**
An OpenTelemetry `assistant_response` event was added for text sent through SendUserMessage or Cowork's message tool. Response logging has to be on for the event to be emitted.